The manager of a small auto repair garage once got a software bill he never saw coming. Now he wants to connect his shop software to Claude, and his first question is what it will cost and when he will find out.

According to the Zapier reference in the build-connector skill of Anthropic's Small Business plugin, Zapier bills per task. A task is roughly every `execute_zapier_*_action` call that runs, which covers both `execute_zapier_read_action` and `execute_zapier_write_action`. In the default on-demand mode, Claude calls these only when a skill runs, so tasks are used only on actual use. The reference also fixes the timing: the estimate goes in front of the business owner before any build. The garage manager therefore sees the expected task bill first, and the connection is built afterward.